To save setup time, a developer at a design agency protected her desk reservation MCP server with an API key and added a tool input for the employee's name. Claude fills in the name, and the server records it. A week later, a designer found a desk reserved under his name that he never asked for.

The workaround doesn't identify anyone reliably. When Claude sends a name as a tool input, anyone on staff can ask Claude to act in a coworker's name. The API key can't settle it either: on Team and Enterprise plans, all members share the one key that an Owner enters in the Claude app.

OAuth fixes this. Each person signs in with their own account, and the access token that Claude sends, a temporary secret for one person, tells the MCP server who is reserving.